**Q: Our x64 container image contains both the glibc and musl Linux packages for the TypeScript Agent SDK because Yarn 1.x installed both. Can I safely trim one?**

Yes. Delete the platform package that doesn't match the libc (C library) of the environment where your app runs. For a glibc runtime on x64, remove the musl package:

```bash
rm -rf node_modules/@anthropic-ai/claude-agent-sdk-linux-x64-musl
```

Both packages are there because Yarn 1.x doesn't apply npm's `libc` field, which roughly doubles the TypeScript Agent SDK's install size on Linux. What decides which one to keep is the libc at runtime, so check the image that your app runs in.

This cleanup suits container images. On a development machine the deletion is only temporary, since Yarn reinstalls the package the next time your dependencies change.